An events-planning company on Claude Enterprise built its internal activity timeline on files that an owner downloads from claude.ai settings. Now the developer is asked to refresh the timeline automatically, and to let readers open the chats behind the entries.

Those files come from the audit log export, which has three limits: a capped lookback window, CSV download as the sole output, and no access to chat, file, or project content. Ongoing programmatic use belongs on the Compliance API, whose Activity Feed returns events as JSON to any key with the `read:compliance_activities` scope:

```bash
curl --fail-with-body -sS \
  "https://api.anthropic.com/v1/compliance/activities?limit=1" \
  -H "x-api-key: $ANTHROPIC_COMPLIANCE_ACCESS_KEY" \
  -H "anthropic-version: 2026-10-21"
```

This call returns the most recent event. Opening the chats uses the content endpoints, which serve Claude Enterprise data only and need a Compliance Access Key with the relevant scope.